**Troubleshooting: checking the fallback credit header after a platform move**

*Situation.* An application writes its own retry after a refusal and redeems fallback credit, the beta Messages API feature that bills a retry on another model as if the conversation had been there from the start. It was built on the Claude API with the `server-side-fallback-2026-07-01` beta header. The team has now moved it to Amazon Bedrock and needs to know whether the setup still holds.

*What to check first.* Look at the beta header. A beta header grants access to experimental features and new model capabilities ahead of their inclusion in the standard API, and fallback credit needs one. The two server-side values, `server-side-fallback-2026-07-01` and `server-side-fallback-2026-06-01`, count for fallback credit on four platforms: the Claude API, Claude Platform on AWS, Claude Models on Google Cloud (Anthropic managed) and Microsoft Foundry. Amazon Bedrock, Amazon Bedrock (bedrock-runtime) and Claude Models on Google Cloud (Google managed) don't list them.

*Fix.* On those last three platforms, send `fallback-credit-2026-07-01` or `fallback-credit-2026-06-01`, on both the first request and the retry. Claude Platform on AWS is a separate offering from Amazon Bedrock, so an application moved there could have kept its original header.

*Verify.* Read `usage.fallback_credit` in the retry's response. A credit that applied shows this status:

```json
"fallback_credit": { "status": { "type": "redeemed" } }
```

In that case the credited tokens have moved out of `cache_creation_input_tokens` and into `cache_read_input_tokens`.